# How Much the Zoom SDKs Add to a Mobile App

Zoom's SDKs (software development kits) add significant size to mobile apps. The Zoom plugin for Claude, kept at `partner-built/zoom-plugin` in Anthropic's knowledge-work-plugins GitHub repository, addresses this in its SDK Size Optimization guide. The guide collects techniques that Zoom recommends, taken from Zoom's official developer forum and blog, for reducing binary size when an iOS or Android app integrates the Zoom Meeting SDK or the Zoom Video SDK. It names two skills as needed for the work: `zoom-meeting-sdk` and `zoom-video-sdk`.

## Reference sizes

For the Meeting SDK, size depends on the platform and on which CPU architectures the build includes. On Android the two architectures in question are `arm64-v8a` and `armeabi-v7a`.

| Platform | Configuration | Meeting SDK size |
|---|---|---|
| iOS | Universal (all architectures) | ~107 MB |
| Android | arm64-v8a + armeabi-v7a | ~97-108 MB |
| Android | arm64-v8a only | ~71 MB |
| Android | armeabi-v7a only | ~47 MB |

The Video SDK gets a single figure in the guide: about 75 MB, on both iOS and Android.

## Why features cannot be trimmed

A developer who never uses virtual backgrounds might hope to drop that code, but the guide reports that Zoom offers neither modular SDK downloads nor feature exclusion. All features are compiled together, so the virtual background module, the screen sharing module and every other bundled feature stay in the app. The guide quotes a Zoom Developer Forum post from August 2024, which said there were "no new updates regarding reducing size of SDK".